The booking system for a chain of climbing gyms is written in Elixir and sends hand-built HTTP requests to Claude to answer member questions. No Anthropic client library is involved, so the developer has no package to upgrade, yet he wants to leave API version `2023-06-01` for `2026-10-21`.

When code calls the Claude API without an SDK, the `anthropic-version` request header selects the version. He sets that header to `2026-10-21`. The equivalent request in cURL looks like this:

```bash
curl https://api.anthropic.com/v1/messages \
  -H "x-api-key: $ANTHROPIC_API_KEY" \
  -H "anthropic-version: 2026-10-21" \
  -H "content-type: application/json" \
  -d '{
    "model": "claude-opus-5-6",
    "max_tokens": 1024,
    "messages": [{"role": "user", "content": "Hello, Claude"}]
  }'
```

The header is only the first step. He also updates his requests for the breaking changes that affect them, tests against `2026-10-21`, and ships the header change and the fixes in a single release.